Counting backward through a conversation, the Claude API starts with the assistant turn in progress when it decides which thinking blocks to retain. A turn with no thinking in it still uses up one place in the count. With a value of 3, the turn in progress is one of the three turns covered, which leaves two earlier ones. This count is the N in `{"type": "thinking_turns", "value": N}`, the `keep` setting of `clear_thinking_20251015`, which is the thinking block clearing strategy in beta context editing (header `context-management-2025-06-27`).